**Can any Anthropic caller that's trusted by the EFS transcripts or review role just claim the "removal" identity and start deleting?**

No. The Enterprise Frontier Safeguards (EFS) Amazon S3 Terraform file for a customer-held bucket puts an explicit Deny, `OnlyNamedRolesMayRemove`, in the trust policy of both roles. A source identity is the `sts:SourceIdentity` value a caller sets when assuming a role, and each of the two roles has one for removal.

```hcl
{
  Sid       = "OnlyNamedRolesMayRemove"
  Effect    = "Deny"
  Principal = { AWS = "*" }
  Action    = "sts:AssumeRole"
  Condition = {
    ArnNotEquals = {
      "aws:PrincipalArn" = each.value.removal_callers
    }
    StringEquals = {
      "sts:SourceIdentity" = each.value.removal_identity
    }
  }
}
```

A principal presenting the role's removal identity is turned away unless its ARN appears in the role's `removal_callers`.